**Example 200 response of Delete Code Artifact**

Delete Code Artifact (`DELETE /v1/compliance/apps/code/artifacts/{artifact_id}`) in the Claude Compliance API returns a JSON body like this with status 200:

```json
{
  "code_artifact_id": "cart_xyz789",
  "id": "cart_xyz789",
  "type": "code_artifact_deleted"
}
```

Here `code_artifact_id` identifies the deleted Code Artifact, the deprecated `id` repeats that value, and `type` confirms the deletion. The 200 means the deletion is initiated and the Artifact is claimed, while content removal completes asynchronously.